A data analyst works in WSL on a laptop with modest RAM. Twice this week, a script that Claude Code ran loaded a huge CSV, consumed all the memory, and froze her machine.

On Linux and WSL, `CLAUDE_CODE_TOOL_MEMORY_LIMIT` caps the memory that Bash and PowerShell tool commands can use. It requires Claude Code v2.1.233 or later, and on v2.1.246 or later the cap also covers Monitor tool commands.

```bash
export CLAUDE_CODE_TOOL_MEMORY_LIMIT=4G
claude
```

The size is written in plain digits, either alone for a number of bytes or followed by `K`, `M`, `G`, or `T`. A value of `0` or `off` turns the cap off. If she later wants `8G`, timing matters: once the first process Claude Code starts has turned the cap on or off, a changed value takes effect the next time she launches `claude`.